**`SELF_HOSTED_RUNNER_SIGKILL_GRACE_MS` defaults to 30000, so my Claude Code self-hosted runner gives up on a stuck child after 30 seconds, right?**

Not at default settings; the effective minimum is 75 seconds. This environment-only setting controls how long the runner waits for the OS to deliver `SIGKILL` to a child process stuck in uninterruptible I/O before the runner itself exits. Its default is `30000` milliseconds, but a floor applies: `--post-session-hook-timeout-sec` plus 15 seconds. When `--push-outcome-on-release` is set, the floor rises by another 30 seconds.

A value below the floor won't shorten the wait. Self-hosted environments are in public beta on Team and Enterprise plans.